Two engineers at a ferry operator disagree in a code review. One says that an unmentioned Slack channel setting for Claude survives an update, because it always has in his API calls. The other says that she lost one that way in Terraform.

Both are describing Claude Tag correctly, through different tools. The Claude Tag API, in beta and limited to Claude Enterprise organizations, leaves a setting unchanged when a direct request omits it. A Terraform apply behaves differently for five settings: `enabled`, `instructions`, `model`, `environment_id` and `guest_policy`. Any of them that is absent from the resource's `settings` is cleared, the channel or workspace inherits it, and the stored value is gone for good.

A channel's reply mode, `reply_mode`, isn't one of the five. It keeps its value when the configuration leaves it out. The review should therefore confirm that each of the five worth keeping is declared.